An exception approved for one security setting at a ferry operator is past its end date, and an admin has also changed the setting since. The developer expects the API to list both reasons, but just one value comes back.

In the Compliance API's Security posture results, `attestation.state` gives a single reason, choosing the first that applies from `check_passing`, `setting_changed`, `review_due`. On an automatic control, an attestation is not in effect while the check reads a value different from the one it was saved on.

`check_passing` means the check now passes, leaving no risk to accept. `setting_changed` means the check fails on a value other than the accepted one, or the accepted risk was already recorded as ended. `review_due` means the end date has come. If the admin's new value still fails, the developer sees `setting_changed`; if it passes, `check_passing`. Neither tells him whether the date has also come.